**Q: My scripted Claude Code runs stall at the start while MCP servers connect. Can I cap that wait?**

Yes, from Claude Code 2.1.274 (September 17, 2026). That release added the `CLAUDE_CODE_MCP_STARTUP_WAIT_MS` environment variable, which bounds how long the first turn of a non-interactive session waits for MCP (Model Context Protocol) servers that are still connecting. A value of `0` means Claude Code doesn't wait:

```bash
export CLAUDE_CODE_MCP_STARTUP_WAIT_MS=0
```

The same release also sped up `--input-format stream-json` sessions. Their first turn stopped waiting up to 2s for still-connecting MCP servers whose tools are deferred by tool search. Those tools arrive on a later turn instead, so don't count on them in the first one. Run `claude --version` to check which version you have installed.